**How many requests fail? The first question for a bad request status**

Count the failures before you debug. If no call to the Safety Cases API gets through, make sure the `anthropic-version` header is present on each request and that the Compliance API has been switched on. If the trouble shows up when you request a flagged message, the value of `error.details.error_code` is what to look up. Sorting failures by scope like this is the way to troubleshoot a 400 error.